Region handling is the Bedrock-specific concern in an upgrade to `anthropic` Python SDK 1.x. Code written against 0.x may count on the region fallback of that older line, so every place that creates a Bedrock client is checked for such a dependency. Those places are the calls to `AnthropicBedrock(` and to its async counterpart, `AsyncAnthropicBedrock(`.